**What comes back after archiving a federation issuer?**

*Does archiving an issuer give me an empty response, or is there an object to parse? And what does that object actually represent?*

There is an object. The Claude API's beta endpoint `POST /v1/organizations/federation_issuers/{federation_issuer_id}/archive` returns a `BetaFederationIssuer`. That object represents a registered external OIDC identity provider (IdP), one that your organization trusts for the RFC 7523 jwt-bearer grant used in workload identity federation. An example is an issuer named `github-actions`. The returned object includes `archived_at`, and if the issuer was already archived, that field keeps its original value.